**We'd like to use an access token instead of a key for pulling Claude token counts. Possible?**

Yes, provided the token has the `org:admin` scope. The legacy Usage and Cost API's endpoints are part of the Admin API, so every call needs Admin API credentials. A Claude Console organization has three choices: an `org:admin` access token, a Console Admin API key (it starts with `sk-ant-admin01-...`), or a personal or service account key scoped to the organization. Keys scoped to a single workspace don't work.

For comparison, an Admin API key goes in the `x-api-key` header:

```bash
curl "https://api.anthropic.com/v1/organizations/usage_report/messages?\
starting_at=2025-01-08T00:00:00Z&\
ending_at=2025-01-15T00:00:00Z&\
bucket_width=1d" \
  -H "anthropic-version: 2026-10-21" \
  -H "x-api-key: $ANTHROPIC_ADMIN_KEY"
```